Tool use adds nothing to tasks that Claude can complete from training alone. In the Claude API, tool use means Claude emits a structured request and the application or Anthropic's servers run an operation. Summarization, translation and general-knowledge questions need no such operation, so a tool round trip is unnecessary for them. Tools become relevant when a task requires something that text alone cannot supply, such as fresh data or an action with side effects.